# Worked example: scheduled dependency checks in a Claude Code project

Priya runs a Claude Code project, a public beta feature on Pro, Max, Ultra, Team and Enterprise plans in which Claude starts a thread for each task she sends.

**Scheduling.** In the project conversation she writes, "Check our dependencies for updates every week." Claude creates a cloud scheduled task. Its runs take place as threads in this project, and the task is listed in the project's **Scheduled tasks** view. A scheduled task she set up earlier, outside the project, keeps working on its own.

**The first run.** The thread shows as running, yet the conversation stays quiet. That is normal: a new cloud thread provisions its cloud environment before Claude begins, and Claude doesn't post every step. Priya opens the thread to see its current work, finds a permission prompt waiting, and answers it there.

**Side tasks.** The thread is a whole session that reports back to the project conversation. To read through changelogs it can use a subagent, which runs inside that session, does the side task in its own context window and returns a summary. This is not an agent team, which is one terminal session starting teammate sessions for a single task.

**Checking the cost.** Later Priya opens **Usage** in **Project settings**, which lists token use per thread along with the amount spent on the project conversation. The dependency checks don't need the largest model, so she can choose a smaller model or a lower effort level for threads. She also tells Claude in the conversation, "Run fewer threads at a time, and answer small questions yourself instead of starting a thread."